To tell incoming Zoom media messages apart, a client can read the message type number. A value of 17 marks a transcript and 18 marks chat, while 14 means audio, 15 means video and 16 means screen share. These numbers from 14 to 18 are the media data message types that the Zoom RTMS media server sends over the media WebSocket, as listed by the partner-built Zoom plugin for Claude in the anthropics/knowledge-work-plugins repository.